Three frontmatter keys and one line of body text are enough to define an agent on self-hosted Claude Managed Agents that uses the built-in tools with no prompt for your approval. The keys give a name, a model (`claude-opus-5-6`) and a tools list containing `agent_toolset_20260401`:

```markdown
---
name: Quickstart agent
model: claude-opus-5-6
tools:
  - type: agent_toolset_20260401
---

You are a helpful assistant.
```

In the Docker Compose quickstart, this content is saved as `quickstart-agent.md`.